A `503` response to a channel removal request in the Claude Tag API means that the API couldn't read the settings it needs to check whether Claude is on in the Slack channel. Removal usually depends on Claude being off, so that check matters. The request removes nothing in this case, and the remedy is to send it again. The Claude Tag API is in beta and available to Claude Enterprise organizations only.